**Runner process in a Claude Code self-hosted environment**

The runner is the process you deploy inside your own network to run Claude Code cloud sessions in a self-hosted environment, which is in public beta on Team and Enterprise plans. Its own jobs are polling for work, preparing each session's checkout, running your lifecycle hooks, and starting and supervising session processes. The load comes from the sessions instead: each is a Claude Code process plus whatever it starts, such as builds, test suites, package installs and MCP servers. Size the runner's container or host for those sessions rather than for the runner process.